Joaquín is moving from accounting into data work and does not yet know how the subjects he must study connect, which ones he is missing, or where a first project should stop. A long written list of topics has not helped him see the shape of it.

The Playground plugin has a template for this, called `concept-map`. It is intended for learning and exploration, and it covers concept maps, knowledge gaps, and scope mapping. Those three match Joaquín's questions: how ideas relate, what he has not learned, and how far the work extends. Like every playground the plugin creates, the result is a self-contained HTML file with controls, a live preview and a prompt output at the bottom. After exploring visually, Joaquín copies the generated prompt back into Claude.